**Q: My Max plan comes with API credits every month. I was planning to spend those in Claude Code once my weekly limit runs out. That works, doesn't it?**

It doesn't. The monthly API credits included with the Claude Max and Ultra plans can't be used in Claude Code, and they can't be used in the Claude apps either. The restriction also covers usage credits, the option that lets you keep using Claude on your plan after a limit, so the monthly API credits can't fund those. To continue after a limit on Max or Ultra, enable usage credits, switch to a Claude Console account and purchase API usage credits, or wait for the reset.